**Default egress for `cma-sandboxes` pods: what's open, what's closed?**

With the default settings of the `cma-sandboxes` Helm chart, which runs Claude Managed Agents (beta) sandboxes on Kubernetes, the network policies leave the public IPv4 internet open. They close three things:

- private address ranges
- the cloud metadata server
- the addresses that you list in `egress.clusterCIDRs`, such as your Kubernetes API endpoint

```yaml
egress:
  clusterCIDRs:
    - 203.0.113.10/32     # your cluster's Kubernetes API endpoint
```

The open part carries a risk. An agent that has been prompt-injected can send what it reads to any address its sandbox can reach, and under the default that covers public IPv4 addresses outside the blocked set.